**How does a change to MCP's main Governance document get made? I assumed the Governance Working Group could edit it directly, given the name.**

For amendments, the Model Context Protocol (MCP) Governance Working Group only supplies the first step. The route has three stages. First, the working group reaches consensus to recommend the amendment. Second, a Lead Maintainer proposes the change. Third, the amendment procedure applies. This path is specific to the Governance document. Substantive revisions to MCP's other governance docs take a different one, in which the group sponsors a Process SEP (a SEP that changes a governance process) and the Core Maintainers vote on it.